**Q: I just installed Anthropic's Small Business plugin and I'm curious what I'll see when the growth-pulse skill runs. What sections does the report have?**

The skill's output template starts with a heading naming the period, followed by one sentence on what that period says about the business's growth engine. Four sections come next, and an appendix closes the report if any data sources were unavailable on that run. In outline, with section contents left out:

```
## Growth pulse — <period>

<One sentence: what this period actually says about the growth engine.>

### The numbers

### What's working

### What isn't

### Do these three things

<Appendix: sources unavailable this run, if any.>
```

When every source was available, there is no appendix to print.